Two teams at a publishing company ask their admin, Aisha, for more web access in Claude Tag. The fact-checkers can't predict which sites Claude will need to open from Slack. The production team only ever needs three vendor sites.

Both requests are answered in the network access setting of an environment, the sandboxed compute configuration that a channel's sessions run in. Aisha creates an organization-shared environment for each team and chooses by what the work needs to reach:

* **Any domain**: for the fact-checkers she selects **Full**. The environment list shows this level as **Full access**.
* **Specific hosts**: for production she lists the three hosts in the new environment's network access setting.

She then sets each environment on the matching channel's page under **Advanced > Sessions > Environment**. New threads in those channels use it.